The scope of the Access Transparency transparency log (beta, read through Anthropic's Compliance API) is limited to integrity after commitment: what Anthropic committed to the log has not changed since. The log does not prove that every access was recorded. It also does not prove that a recorded event accurately describes the access. What Access Transparency covers, and when its events arrive, are unaffected by the log.